# Finding slow spots in Claude API code with Claude Code

When an application built on the Claude API keeps its users waiting, Claude Code can look for the places responsible and test quicker settings against the developer's eval. The command to type in Claude Code for this job is shown below. It was among the additions in release 2.1.319, dated November 6, 2026.

```
/claude-api latency-optimize
```